# Four Kinds of Schwab Date Compared

Anthropic's Claude for Financial Advisors plugin includes rules for reading Schwab, a custodian, and those rules handle dates differently depending on the tool.

| Data | Tool or field | What the rules tell Claude |
| :-- | :-- | :-- |
| Date opened | `establishedDate` | Read it from `schwab-as-list-accounts`. |
| Alerts and status feed | End date | Leave it out. |
| Transactions | `filterStartDate`, `filterEndDate` | Send both or neither. |
| Balances | As-of time | Use `schwab-as-list-balances`. |

**Opened versus linked.** `establishedDate` is the date an account was opened, and both `schwab-as-list-accounts` and `schwab-as-list-profiles` return it. `linkedToMasterDate` records something else: when the account was linked to the firm's master account. It is the only one of the two that `schwab-as-list-account-owners` returns.

**Alerts versus transactions.** These two windows follow different rules. For alerts and the service-request status feed, whose dates are Eastern Time, the end date defaults to now, and one set later than the present moment in Eastern Time is refused. The look-back limit is 18 months for alerts and 90 days for the feed. `schwab-as-list-transactions`, by contrast, rejects a start date that comes without an end date, and an end date without a start date. Sending neither gives its default window.

**As-of versus today.** An as-of time states when a figure applied. Among Schwab's balance tools, only `schwab-as-list-balances` returns one, in Eastern Time, so the rules call for that tool even when a single account is being read. The time travels with every balance and position figure. If a figure has no as-of time, Claude is told to say so and never to put today's date in its place.